A finance controller is reviewing next year's budget for translating a software product, and much of the cost goes to people checking and correcting text. He asks whether AI translation reduces that work or merely moves it.

The Lokalise case study on claude.com reported two relevant figures. Over 80% of Lokalise AI translations were ready to publish without post-editing, meaning that nobody had to correct them afterward, and they met human translation quality standards. Customers saw 80% cost savings compared to traditional translation methods.

The two numbers are linked, because the case study attributes the savings to reducing the need for manual review. Lokalise is a localization platform that reached these results with a suite of AI models, into which it had incorporated Claude 3.5 Sonnet.